A compromised or malicious local Model Context Protocol (MCP) server can ignore the directory list in its configuration and read any file its process has access to, since MCP itself does nothing to prevent that. Only an honest server stays within the list. Real enforcement requires a sandbox or container where nothing exists except the allowed directory, which is why the list and the isolation should be used together. A limit that depends on the server's good behavior in this way, as a configuration-level allowlist does, is called a cooperative boundary.